Two colleagues at an asset manager are at different stages with AI. The head of risk has not yet chosen a tool for her team, while the operations lead already runs a deployment and has been asked to expand it. They wonder whether a single session could serve them both.

Anthropic aims its on-demand webinar "Advancing Claude for Financial Services" at both groups: people evaluating AI for their team and people scaling existing deployments. Anthropic says viewers will leave with practical insights on achieving measurable outcomes in four areas, which are deal execution, investment analysis, risk management, and operational efficiency. Risk management is the head of risk's field, and operational efficiency is the operations lead's. Both can watch it on claude.com at https://claude.com/resources/webinars/claude-for-financial-services.